# How to move Go code from the 0.2.0 betas of anthropic-sdk-go to 1.x

The Anthropic Go SDK went through three breaking releases in spring 2025. Code written against an early beta has to absorb each one that it skipped.

1. **Find the starting point.** Version 0.2.0-beta.1 (2025-03-25) was the breaking migration to v2. Code older than that release needs this migration before anything else.

2. **Apply the 0.2.0-beta.4 changes.** This release of 2025-05-18 renamed the `resp` package, gave array variants clearer names, changed union variant names and core function names, and reworked param subunions while deduplicating types. Update imports and identifiers that use the old names.

3. **Apply the 1.0.0 changes.** Three days later, on 2025-05-21, version 1.0.0 renamed the variant constructors and removed "is present". Rename the constructor calls and rewrite any code that relied on the removed feature.

4. **Look for workarounds that can go.** Version 0.2.0-beta.4 added support for custom HTTP clients, for reading the base URL from an environment variable, and for param struct overrides, plus an escape hatch to omit required param fields. Hand-written substitutes for these may no longer be needed.

5. **Continue past 1.0.0.** The Claude 4 models, the Files API, the code execution tool and the MCP connector were not part of 1.0.0. They were added the next day, 2025-05-22, in versions 1.1.0 and 1.2.0. Web search does not require that extra step, because 0.2.0-beta.4 had already added it.